Halfway through an AI trial at a property management firm, data analyst Wren finds that most maintenance records are inconsistent and messy, and her manager proposes stopping until everything is cleaned up. Anthropic's Enterprise AI Transformation Guide says that data quality and availability issues often surface mid-pilot, when teams discover that their existing data isn't structured for AI applications.

Its advice is to implement pragmatic workarounds rather than pause the pilot, and it gives two. A team can start with better-quality data subsets while simultaneously improving broader data practices. Alternatively, it can use AI to help clean and structure the problematic data itself. Wren could continue the pilot on the buildings whose records are in good order while the firm improves its record keeping, or she could put AI to work on structuring the messy records.